**Q: Is support for Client ID Metadata Documents mandatory in MCP? And did MCP define that format itself?**

Support is at the SHOULD level, and the format comes from the IETF. In version 2026-07-28 of the Model Context Protocol (MCP) authorization specification, both MCP clients and authorization servers SHOULD support OAuth Client ID Metadata Documents for client registration. The mechanism lets a client identify itself with an HTTPS URL that points to JSON metadata. Once an implementation does support it, the rules tighten: it MUST follow the requirements of the IETF draft "OAuth Client ID Metadata Document", draft-ietf-oauth-client-id-metadata-document-00, available at https://datatracker.ietf.org/doc/html/draft-ietf-oauth-client-id-metadata-document-00.